Customers with workloads subject to ITAR got their first region for running those workloads with Claude Mythos, Anthropic's cybersecurity model, as Anthropic stated on November 30, 2026. The condition is that the customer must be approved. That first region is AWS GovCloud (US), where verified organizations reach Claude Mythos 5.2 by way of Amazon Bedrock.